A real estate broker who has never written code wants an automated caller to sort her leads, and she wants a say before anything in her setup changes. On the voice agent platform Vapi, she can use Composer, a Claude-powered AI agent that lets anyone build and configure voice agents through natural-language conversation. She types a request such as "build me an outbound agent that qualifies real estate leads, transfers hot ones to my sales team, and logs the call in HubSpot". Claude has a tool suite that mirrors the full Vapi API. It selects and invokes the right tools and streams the results back. Any action that mutates state, meaning one that changes something, goes through an approve/deny flow. Composer's loop is multi-turn and persistent across sessions, so she can return later and continue.